Getting discovered by teams that use Claude depends on what a company offers. Anthropic described three routes on September 23, 2026: creating a connector or plugin, applying to list a Claude-powered agent or product, or joining the Claude Partner Network. Each route is meant for companies that build tools, products or services for Claude customers, and each is a path to being listed in the Claude Marketplace.